YELLOW, the rating that sends specific items to a lawyer, is the result for a one-way NDA when the team's playbook has no position on its fact pattern, and the approver is shown the user's questionnaire answers. Where a playbook position exists, Claude weighs it together with those answers to choose among GREEN, YELLOW and RED. This decision procedure follows the one-way NDA questionnaire in the nda-review skill, which is part of Anthropic's commercial-legal plugin.